**Writing a parser for local session transcripts**

A parser for Claude Enterprise transcripts of sessions run on users' machines must decode tool arguments from a string, because they arrive JSON-encoded, as in `"input": "{\"file_path\":\"tests/auth_test.py\"}"`. That field sits beside `id`, `name` and `truncated` in a `tool_use` block. Tool output comes in a `tool_result` block, with `tool_use_id`, `name`, `is_error`, `truncated` and its own `content` array of `text` entries. Prose comes in a `text` block with `text` and `truncated`. These three block types fill the `content` array of each `user` or `assistant` message from the Compliance API local session messages endpoint.